The memory tool on Claude Platform persists state across conversations while the agent's other tools do the work. It belongs in any long-running agent that must remember earlier sessions, for example a support agent that recalls a customer's previous issues or a project assistant that tracks decisions made last week. The Claude API declaration is shown below, and other tools go next to `memory` in the same array.

```json
{
  "tools": [{ "type": "memory_20250818", "name": "memory" }]
}
```